**My notes say that when Claude Code's background service dies at startup, you sit through a 45-second wait and get no explanation. Still accurate?**

That describes versions before v2.1.246. Back then, if the background service (the process hosting background sessions) exited early, you only learned about it once 45 seconds had passed, and the message omitted the service's error line:

```text
background service did not become reachable within 45s
```

From v2.1.246 on, the failure is reported as `background service exited before it became reachable`, together with the first error line the service printed, or `nothing on stderr` if it printed none. Seeing the 45-second wording for an early exit points to an older install.